Kwame, a sales consultant, starts a long market research task with Claude at the office and then has to catch a train. His habit has been to carry his laptop half open so the work won't stop. Whether that's needed depends on the kind of Claude Cowork session he's running; Cowork is where Claude works through the steps toward an outcome he describes. A local session relies on Claude Desktop remaining open, but a session in the cloud carries on in the background. With a cloud session, Kwame can open it from any device to see how far it has come. On Team and Enterprise plans, Cowork on web and mobile requires **Cowork in the cloud**, which Enterprise plans have off by default.